Writing a terminal helper for a travel agency, a developer has one call that submits the question and another that listens for what happens next. He isn't sure which should come first.

For a Claude Managed Agents (beta) session, the listener comes first: open the event stream, then send the user message. The event stream is the sequence of session events, such as agent messages and status changes. In the Python SDK it is opened in a `with` block, the `user.message` is sent inside that block, and the loop branches on `event.type`. Here `client` is an `Anthropic()` instance:

```python
with client.beta.sessions.events.stream(session_id) as stream:
    client.beta.sessions.events.send(
        session_id,
        events=[{"type": "user.message", "content": [{"type": "text", "text": "Draft an itinerary."}]}],
    )
    for event in stream:
        match event.type:
            case "session.status_idle":
                if event.stop_reason.type != "requires_action":
                    break
            case "session.status_terminated":
                break
```

Further `case` branches handle types such as `agent.message`.